# Choosing Between xlsx-author and the Live Excel Tools

The earnings-reviewer agent plugin in Anthropic's financial-services GitHub repository includes a skill named `xlsx-author`. Its job is to produce a .xlsx file on disk rather than drive a live Excel workbook, and it is intended for managed-agent sessions in which no Office app is open. Whether it applies depends on how the agent is running.

**Are `mcp__office__excel_*` tools available?** These tools are present in Cowork plugin mode. When they are, the skill directs Claude to use them and to leave `xlsx-author` aside. Its reason is that the Office tools work on the user's live workbook and come with review checkpoints. The skill calls itself "the file-producing fallback for headless runs."

**Is the run headless, and is a workbook the deliverable?** Headless refers to managed-agent (CMA) mode, where no open Office app is available. If an Excel workbook has to be handed over as a file artifact, instead of through edits made with `mcp__office__excel_*`, `xlsx-author` is the skill to use.

**Once xlsx-author is chosen, where does the file go?** The skill sets an output contract in three parts:

1. Write the workbook to `./out/<name>.xlsx`.
2. Create the `./out/` directory if it does not exist.
3. Return the relative path in the final message, so that the orchestration layer can collect the file.